A CTO named Beatriz asks two things before letting an AI into the incident channel: could it change production, and can her team approve a few safe automatic fixes?

The `oncall-setup` skill in Anthropic's oncall-kit repository answers both in Phase 2 (Interview). Claude states the read-only guarantee once, as a statement rather than a question, so that the team knows the contract. The on-call agent never changes the state of any monitored system. Its only outputs are messages, log entries, proposed PRs and pages. There is no allowlist to configure, so Beatriz has no list of approved fixes to fill in.

Teams that want automated mitigation are outside the kit's scope. The skill says that they should design it separately, on an accountable human identity.